Claude can no longer open support tickets for a software company, and the thread shows HTTP 403 with "request blocked: this credential's allowed hosts include its own token endpoint". The admin on duty needs to know which setting to change.

The ticket API is reached through an authorization server connection in Claude Tag's federated agent access, where the server's token endpoint issues the access token used for API calls. An organization Owner, or an admin with full Claude Tag management permission, opens the connection's **Edit connection** dialog and sets **Allowed hosts** to only the APIs that Claude calls with the returned token, for example `api.example.com`. No wildcard may cover the token endpoint's host.

If the API and the token endpoint share one host, there are two options: use a different host for one of them, or remove the server and connect it again with **Allowed API paths** listed.